For two months, Oren has tagged Claude every Friday to compile his research group's status roundup. He has checked each one, and they have been consistently good. Now the weakest link is his own memory: he has set a phone alarm just to remember to ask.

Oren is using Claude Tag, Claude working inside a team's channels and threads, and he has reached the point where it can be allowed to do more on its own. Once results on one kind of task are reliably good, there are three ways to extend its independence: let it reply without being tagged, have it repeat tasks on a schedule, and let it look after something ongoing. Repeating the roundup on a schedule matches his problem. The condition matters: this step follows checked, reliably good results on that kind of task.